**Questions and answers for educators considering Learning Commons**

*What is Learning Commons, and where is it found?*
It is a plugin for Claude, listed in the Claude marketplace at claude.com/marketplace/plugins/learning-commons-knowledge-graph. The page offers an "Add to Claude" button.

*Which level of education does it address?*
The plugin is aimed at K-12, meaning kindergarten through twelfth grade. Within that range it covers standards, skills, and learning progressions.

*What kind of output is it meant to help with?*
Instructional content. According to the marketplace listing, Learning Commons helps users generate material that is more precise and aligned to standards. The listing adds that this material supports coherent learning, and that it reflects educational best practices as well as learning science. Those benefits are the listing's own account of the plugin.

*How many tools does it provide, and what are they called?*
There are three, and the listing gives them in this order:

- `find_learning_components_from_standard`
- `find_standards_progression_from_standard`
- `find_standard_statement`

*Do the tool names say anything about their focus?*
Each one names a thing to find. The first names learning components and the second names a standards progression, and both end in `_from_standard`. The third names a standard statement. Standards figure in all three names, which fits the listing's emphasis on standards-aligned instructional content.